A language-tutoring chatbot written in TypeScript has a branch that should tell students "connection lost". That branch never runs. Whenever the network drops during a Claude API call, the generic error message appears.

The cause is the order of the checks. In the Claude API TypeScript SDK, `APIConnectionError` (network failure) is a subclass of the base class `APIError`, so an earlier `instanceof Anthropic.APIError` test matches it first. The chain should run `NotFoundError`, `RateLimitError`, `APIConnectionError`, then `APIError`:

```typescript
catch (err) {
  if (err instanceof Anthropic.NotFoundError) {
    // 404
  } else if (err instanceof Anthropic.RateLimitError) {
    // 429
  } else if (err instanceof Anthropic.APIConnectionError) {
    // network failure
  } else if (err instanceof Anthropic.APIError) {
    // base class, checked last
  }
}
```

With this order, the chatbot's "connection lost" message comes from the third branch.